To make Claude's response follow a plain JSON schema from C#, a feature called structured outputs, express the schema as a dictionary from string keys to `JsonElement` values. Every entry, such as `type`, `properties`, `required` or `additionalProperties`, is converted with `JsonSerializer.SerializeToElement(...)`. The Claude C# SDK accepts that dictionary as the `Schema` of a `JsonOutputFormat`, nested in the `OutputConfig` of the `MessageCreateParams` sent by `client.Messages.Create`.

```csharp
var schema = new Dictionary<string, JsonElement>
{
    ["type"] = JsonSerializer.SerializeToElement("object"),
    ["properties"] = JsonSerializer.SerializeToElement(new { email = new { type = "string" } }),
    ["required"] = JsonSerializer.SerializeToElement(new[] { "email" }),
    ["additionalProperties"] = JsonSerializer.SerializeToElement(false),
};

var response = await client.Messages.Create(new MessageCreateParams
{
    Model = Model.ClaudeOpus5_6,
    MaxTokens = 1024,
    Messages = [new UserMessageParam { Content = "Extract the email: John Smith (john@example.com)" }],
    OutputConfig = new OutputConfig { Format = new JsonOutputFormat { Schema = schema } },
});
```